**Matching a Python function to the custom tool on an agent**

The name links the two halves of a custom tool in Claude Managed Agents. On the agent, the declaration reads `"type": "custom"` and `"name": "run_tests"`, with a required string property `test_path`. On the client, the session tool runner needs an async function called `run_tests`, named exactly as on the agent, in its `tools` list.

```python
from anthropic import AsyncAnthropic, beta_async_tool

@beta_async_tool
async def run_tests(test_path: str) -> str:  # named as on the agent
    return "All 42 tests passed."

runner = AsyncAnthropic().beta.sessions.events.tool_runner(session.id, tools=[run_tests], max_idle=None)
```

The decorator that turns the function into a tool is `@beta_async_tool`.